To change how the on-call agent behaves in an oncall-kit channel, a team edits markdown playbook and policy files through a pull request, because those files are where the behavior is defined. The work they govern covers monitoring alert channels, a first-pass diagnosis when an alert fires, the incident log and the Monday handoff. Actions stay with humans, since the agent only proposes. Anthropic's `ONBOARD.md` describes this read-only agent as @Claude in the team's channel.